On his first month-end close, a junior accountant opens a wide workbook of digital asset books and has no idea which sheet to read first. The file is a TRES Finance Ledger Reconciliation report (`RECONCILIATION_LEDGER`). The analysis playbook of `tres-report-analyzer`, a skill in the TRES Finance plugin for Claude Code, calls it the most complex report, with 7 tabs and 57 columns. The playbook prescribes a top-down strategy: start from the Summary tab and drill down only where checks fail. In practice, Claude is told to read the Summary tab's Check row first. The detailed tabs, such as Inventory Reconciliation, Running Token Reconciliation and Roll Forward Reconciliation, are where the drill-down goes when a check has failed.